A company runs two products, a newsletter writer and a survey analyzer, each with its own OAuth app. A customer approved paying for Claude usage through the newsletter writer only. A shared job signs that customer's newsletter request with the analyzer's credentials and gets 403 `user_profile_billing_not_authorized`.

With linked billing on Claude Platform OAuth (in beta), the request itself is the first thing to check for this error. It must name the user profile that the customer linked. It must also authenticate as the operator service account of the app they linked through, or with the access token of that connection, the record tying their Claude organization to the profile.

Another app's service account gets this error if the customer hasn't linked through that app. The job should switch to the newsletter writer's operator service account. A new connection doesn't help with a mistaken request.